The support lead at a bike retailer asks Marco whether someone deliberately fixed how Claude takes part in their Slack channel, for example answering only when @-mentioned, or whether nothing has been saved for it. Marco first plans to check the workspace, but that would tell him nothing, because in the beta Claude Tag API only a channel stores a `reply_mode` and no settings level passes one on.

The field to read is `sources.reply_mode` on the Slack channel object. It names the channel itself, a source of `type: "slack_channel"`, when the channel stores a reply mode. With `include_inherited=true`, which reports the settings that apply in the channel, and no stored mode, the source is `default`.

When the channel stores none, Claude follows the reply mode chosen in Slack, if one was, and otherwise `automatic`. A stored reply mode can be changed but never cleared.